**Checklist for making a verdict server reachable from Claude**

For Claude to get an allow or deny answer from your AI security server, the server needs:

* an `https://` URL on port 443;
* a publicly routable host on a domain you control;
* a direct answer, because redirects are treated as failures and never followed;
* HTTP 200 on every verdict.

A development shortcut such as ngrok or another reverse tunnel won't work, as Anthropic's network policy blocks those hosts. These are the endpoint requirements of Inference hooks, a Claude Enterprise feature.